**A colleague uses "self-hosted sandboxes" and "self-hosted Claude Managed Agents" interchangeably. Are they two names for one setup?**

No, they are different setups, and the difference decides where transcripts live. With self-hosted sandboxes, the sandboxes are the only part you host, and Anthropic runs everything else. That still counts as Anthropic running Claude Managed Agents, so Anthropic stores each session's transcript, meaning its history, until you delete it. Legacy zero data retention (Legacy ZDR) doesn't extend to those transcripts.

Self-hosted Claude Managed Agents goes further: you operate the server and its database along with the sandboxes, and you store the transcripts yourself. Model calls in that setup still carry the conversation to your inference provider.